Someone who works with AI has to decide which parts of the work to do together with the AI and which parts to handle alone. Effective collaboration still rests on that person's own expertise and judgment. The AI Fluency Framework, presented in the Claude Academy course "AI Fluency: Framework and Foundations", calls this decision-making competency Delegation and counts it among its four core competencies, the 4Ds.